Developers who are about to call Claude Models on Google Cloud (Anthropic managed) need one value handed to them by the person who set up the account. That person opens the Claude Console in the fourth setup step, copies the value there and shares it with the team. No caller of the offering is exempt from needing this value, which is the workspace ID.